The logs of a file-organizing agent show a pattern its developer dislikes. Built on the Claude API to sort a photo studio's folders, it announces its plan at length, makes many small tool calls and closes each step with a paragraph of confirmation. He pays for all of those tokens and would like a brisker worker.

Lowering the effort setting addresses all three symptoms. Effort is the Claude API parameter that trades thoroughness against token efficiency, and on models that support it, it is set in the request as `output_config: {effort: ...}`. At lower effort, Claude issues fewer tool calls and consolidates them, writes less preamble, and gives terser confirmations.

If his agent currently runs above `medium`, that value is a reasonable step down, since it is often a favorable balance:

```
output_config: {effort: "medium"}
```

Because the setting is a tradeoff, the token savings come with less thoroughness.